A setup token for a Claude Enterprise MCP tunnel is an Owner's token that lets the tunnel stack's setup component add a certificate authority (CA) to the tunnel. When the tunnel already has one and you use your own certificates, revoke it first and check the tunnel's CAs before setting up the certificates. "Your own certificates" covers two options: "Your own CA" and "Your own server certificate".